The fast mode setting `speed: "fast"` has to be removed in two cases during a migration to Claude Fable 5.2 or Claude Mythos 5.2. The first case is Claude Managed Agents, where the setting can appear in the agent's `model` object and should be deleted. The second case is any move in which Anthropic's fast mode availability list does not include the destination model.